**Describing a date and time function to Claude in Python**

A function that returns the current date and time in a chosen format can be offered to Claude as a tool. Its definition has to give the function name, state what it returns, and declare a format argument that uses Python's strftime format codes. The dictionary below does that:

```python
get_current_datetime_schema = {
    "name": "get_current_datetime",
    "description": "Returns the current date and time formatted according to the specified format",
    "input_schema": {
        "type": "object",
        "properties": {
            "date_format": {
                "type": "string",
                "description": "A string specifying the format of the returned datetime. Uses Python's strftime format codes.",
                "default": "%Y-%m-%d %H:%M:%S"
            }
        },
        "required": []
    }
}
```

This example tool schema is stored in the variable `get_current_datetime_schema`.